**A notice where a toggle was expected**

Seeing a notice about programmatic access in the Claude Console's **Create tunnel** dialog means your role lacks permission to manage federation rules. You can finish creating the MCP tunnel as usual (the feature is in research preview on Claude Platform), and your stack will take the manual credential flow. Roles that do hold the permission get a control in that spot instead, off by default, labeled **Set up programmatic access**.